**No MCP server, no CLI, yet my plugin shows `reach: privileged`. Which declarations cause that?**

`reach` is the Claude Enterprise Plugins API's summary of how far a plugin version extends on members' machines and beyond. Among the triggers for `privileged` in a version that is not `remote` are these declarations:

- A hook of any type, including one that posts to a URL.
- A monitor, meaning a background command that keeps running during a session. A `monitors/monitors.json` file counts.
- An LSP (Language Server Protocol) server. A `.lsp.json` file at the plugin's root counts.
- A workflow, meaning a script that Claude Code can run. Any file in a `workflows/` folder at the plugin's root counts.
- Settings that the plugin applies to the member's app.

A single one is enough.